**Incomplete line items do not stop a quote**

A 40-line RFQ (request for quote) with one underspecified item should produce 39 prices and one question, according to the `quote-build` skill of the Claude for Manufacturing plugin. Lines on the intake form that lack a quantity or a material are left unpriced and reported as blocked, while everything else is quoted. The same skill sets a two-sided rule for earlier jobs used as comparisons: the grounds for treating each as similar must appear together with the ways the present job departs from it.